Making an uploaded file unusable in Claude messages after a set time and guaranteeing that the file is deleted are two different things. An expiry accomplishes the first, since a request referencing an expired file fails. It does not promise the second, so data handling plans shouldn't assume that it does. This caveat applies to the Files API upload parameter `expires_in_seconds`.